**Q: My Rust code polls an environment for work and treats the result as a `BetaSelfHostedWork`. The types don't line up. Doesn't polling always hand back a work item?**

It does not. In the Anthropic Rust SDK, the beta method `client.beta().environments().work().poll(WorkPollParams)` sends `GET /v1/environments/{environment_id}/work/poll`, and awaiting it returns `Option<BetaSelfHostedWork>`. The result is either `Some` with a self-hosted work item or `None`, and your code must handle both cases.

```rust
// polled: Option<BetaSelfHostedWork>
match polled {
    Some(work) => { /* handle the work item */ }
    None => { /* no work item was returned */ }
}
```

Among the methods on `work()`, only `poll` returns an `Option`. For comparison, `retrieve(WorkRetrieveParams)` returns `BetaSelfHostedWork` without that wrapper.